**Our test runner writes its own output format. Do we have to switch to the scaffold that `/claude-api build-eval` generates?**

No. When you build an eval for a Claude app and already have a harness, meaning a script that runs the app over test inputs, the harness stays. Add a thin adapter that emits `results.jsonl` and a `traces/` directory in the shape the eval report expects. That output shape is the only contract the report needs, so nothing else about your runner has to change.

An existing grader, the function that scores each output, gets similar treatment: wrap it so the eval can call it, and don't rewrite it. The exception is grading that fails an audit or that the app's owner doesn't trust. In that case the grading is rebuilt.